**Bypass permissions mode in Claude Desktop**

Bypass permissions mode is the Claude Desktop Code tab's equivalent of the Claude Code CLI flag `--dangerously-skip-permissions`. How it becomes available depends on the plan. On Pro, Max, and Ultra plans, the user enables "Allow bypass permissions mode" in **Settings > Code** or **Settings > Claude Code**. On Team and Enterprise plans, organization policy controls the mode.